**Compliance API 403: retry or fix?**

Fix first. Repeating the same Claude Compliance API call with the same key won't clear a 403 Forbidden. The usual remedy is one of two things: create a key that carries the scope (the permission, such as `read:compliance_user_data`) that your current key lacks, or switch to the right type of key. Resend after that.

Deletes have one more possible cause. When the 403 comes from deleting a project or a file, the organization's settings may have refused the delete. For those calls, don't assume that a missing scope is the problem before reading the error body.